Mei administers Slack for a manufacturer where a channel also appears under another workspace. She thinks Claude's model or reply behaviour in that channel may come from that other side, and she needs identifiers that Slack itself uses.

The public-beta Anthropic Terraform provider exposes them in the `anthropic_beta_claude_tag_slack_channel` data source, which describes a Slack channel set up for Claude Tag. Its `sources` attribute names the settings level each value comes from. Both `sources.model.slack_grid_channel` and `sources.reply_mode.slack_grid_channel` hold a nested `slack` attribute with Slack's own identifiers for the channel under that other workspace. Inside it are two read-only strings. `channel_id` is Slack's identifier for the channel and starts with `C` or `G`, such as `C0456EFGH`. `workspace_id` is Slack's identifier for the workspace the channel is in and starts with `T`, such as `T0123ABCD`. For the model, Mei reads `sources.model.slack_grid_channel.slack.channel_id` and `sources.model.slack_grid_channel.slack.workspace_id`.